When a model fills in tool arguments, the strings it supplies could end up inside a request URL as path segments. The TypeScript MCP server for Claude Managed Agents, published in anthropics/claude-quickstarts, does not let that happen unchecked. Whether or not the `ALLOWED_AGENT_IDS` allowlist of permitted agents is in use, each identifier is tested ahead of the API call against the patterns `agent_…`, `sesn_…` and `sevt_…`.